The evening before a study group, a freelance data analyst wants his laptop ready for the agent-memory exercises. Setup for the Code with Claude workshop "Agents that remember" starts by cloning the cwc-workshops repository and adding an API key:

```bash
cd cwc-workshops/agents-that-remember
cp .env.example .env          # open .env and add your ANTHROPIC_API_KEY
```

He must then wait. His organization has to be opted into the research preview before the next step, a condition the workshop marks as important. Once it is added, he runs the bootstrap script and loads the variables it writes:

```bash
./scripts/bootstrap.sh
source .bootstrap-vars
```

The order matters: key in `.env` first, preview access second, bootstrap last. The `source` line makes the script's saved IDs available in his shell for the later commands.